**Troubleshooting the Anthropic Rust SDK (`anthropic` crate, beta)**

**The client for my cloud platform isn't available.** Platform clients depend on Cargo features, the optional parts of the crate. Confirm that the right one is on: `bedrock`, `aws`, `vertex`, `google-cloud` or `foundry`. Feature and module names can differ. The `google-cloud` feature pairs with the `google_cloud` module, and `bedrock` serves both `bedrock_mantle` and `bedrock`. After `cargo add anthropic --features vertex`, for example, this client for Claude Models on Google Cloud (Google managed) can be built:

```rust
use anthropic::platforms::vertex;

#[tokio::main]
async fn main() -> anthropic::Result<()> {
    let client = vertex::ClientBuilder::from_env()
        .region("global")
        .project("my-project")
        .build()?;
    Ok(())
}
```

**I expected the system's TLS library to be used.** Without further setup, the SDK uses rustls. Run `cargo add anthropic --features native-tls` to swap in the system library.

**My code broke after a minor upgrade.** The SDK's versioning is SemVer in Cargo's sense, and while the SDK is below 1.0, minor releases can include breaking changes.

**I need to know which Claude API version my requests use.** No request goes out without one. For this version of the SDK, it is `2026-10-21`.

**My problem isn't covered here.** Open an issue at https://github.com/anthropics/anthropic-sdk-rust/issues. The SDK's GitHub repository takes bug reports, questions and suggestions there.